**Q: An Owner at my company says they enabled Enterprise Admin Console sign-in for our provider. What do I actually do on my machine, and how can I tell it took?**

Run this command in your shell:

```bash
claude auth login
```

In the browser, select your organization. To confirm that it worked, look for `Signed in to the organization` in the terminal. This Claude Code sign-in method applies only if an Owner turned on Enterprise Admin Console sign-in for your organization's provider or gateway, which yours has done. It also has a Claude Code version requirement, so check that your installed version qualifies before you start.